**Q: Is raw file text, with no numbering at all, an allowed answer to a `view` call from Claude's text editor tool? And what do I give up if I send it that way?**

It is allowed, since line numbers in a `view` result are not required. What you put at risk are the two parameters of `str_replace_based_edit_tool` that work by line. One is `view_range`, which examines a specific section of a file, and the other is `insert_line`, which adds content at a precise location. Prepended numbers are essential for using either one successfully.

A numbered result puts the number in front of each line:

```text
1: def is_prime(n):
2:     """Check if a number is prime."""
3:     if n <= 1:
```

If your application handles ranged views or the `insert` command, number the lines in the `tool_result` content, starting from 1.